**On-demand and background compaction**

On-demand compaction on the Claude API uses a separate request to return the summary that replaces a conversation's earlier turns. Sending that request in the background is called background compaction, and with it no turn waits for the summary at all. This differs from compaction triggered at a token threshold, where the request crossing the threshold must write the summary before answering. The Claude Cookbook's example starts background compaction once the prompt passes 50K tokens.